# Design note: where human confirmation goes in a computer use executor

**Context.** Our agent calls `claude-opus-5-6` on the Claude Messages API with the computer use toolset, `computer_toolset_20260801`. The model requests desktop actions, and our application carries them out on a container or virtual machine that we control. We want a person to approve consequential actions, such as completing a purchase.

**How requests arrive.** `claude-opus-5-6` can plan a short sequence, for example a click, some typing and a screenshot, and return it as several `tool_use` blocks in a single response. This is a batch action. Its response shape matches parallel tool use, with one difference in handling: the blocks are ordered steps and are never run concurrently.

**Executor rules.**

1. Walk through every `tool_use` block in the order it appears in `content`.
2. Choose the implementation from two fields, the `name` of the member tool (the individual action, such as `left_click`) and `toolset_name`.
3. Pass the block's `input` to that implementation.
4. Stop executing at the first failure. Later actions usually assume that earlier ones worked. If a click misses its field and the following `type` still runs, the text goes wherever focus happens to be.

**Decision.** The confirmation check sits inside the per-block loop, immediately before each block executes.

**Alternative rejected.** We considered a check between API calls, after a turn's actions have run. A batch can finish an entire multistep action within one turn, so by that point a form could already be filled in and submitted. Checking ahead of each block lets the reviewer step in before the consequential click happens.